Which limit did the newspaper hit? The developer of a headline-suggestion tool wants to display it, but the Claude API's 402 `linked_organization_spend_limit_reached` response doesn't say.

The tool charges the newspaper's Claude organization through linked billing (Claude Platform OAuth, beta). Someone at the newspaper with the Admin or Billing role has to check three things in the Claude Console:

- **The spend cap for this app:** set or raise it on the app's page under Linked platforms. A cap set there replaces the default cap that the customer set for all linked platforms.
- **The organization's monthly spend limit:** raise it under Spend limits.
- **The credit balance:** buy credits on the Billing page.

The tool's error message should list all three and name the required role. Resending the same request doesn't help while the cause lasts.